**Reference: what the Claude SDK tool runner does unprompted, and how to hold a call back**

The tool runner (beta) drives the tool-use loop on your behalf, and two of its automatic behaviors matter for design.

First, it calls your tool functions as soon as Claude requests them. A tool that sends email, changes a database or moves money therefore needs validated inputs, and a destructive operation needs human approval.

Second, the Python runner from `anthropic` 1.1.0 and the TypeScript runner from `@anthropic-ai/sdk` 0.121.0 resume `pause_turn` responses, which occur when the server-side tool loop reaches its iteration limit. Every such resume is counted against `max_iterations`.

For approval flows, prefer the manual agentic loop and place the check inline, immediately before your code calls the function. If the code already uses the runner, the gate depends on the SDK:

| SDK | Taking over the loop | Effect on the function |
|---|---|---|
| TypeScript | `runner.pushMessages(...)` | Stopped if a `tool_result` is pushed for every call; pushing only the assistant turn lets the tools run |
| PHP | `$runner->pushMessages(...)` | Same condition as TypeScript |
| Java | `runner.setNextParams(...)` | Stopped |
| Ruby | `runner.feed_messages(...)` inside `each_message` | Stopped, but `max_iterations` ignores those turns, so count them yourself |
| Python | `runner.append_messages(message, tool_results)` | Runs anyway; `break` stops it but leaves the call pending, so call `runner.close()` before leaving |
| C# | `runner.PushMessages(...)` | Runs anyway; gate in `Run` and return a "user declined" result |
| Go | None, as `AppendMessages` doesn't take over | Gate in the tool's handler |